**Showing Claude for Intune in Company Portal for unenrolled devices**

Employees with personal devices not enrolled in Intune get Claude for Intune, the managed version of Claude for iOS, straight from the App Store as "Claude Intune". Once they use "Continue with Microsoft", the organization's app-protection policy takes effect, so adding or assigning the app in Intune is unnecessary. Admins create that policy beforehand, since uncovered employees get signed out. An admin who also wants a Company Portal listing can optionally add an iOS store app and give the user group the assignment "Available with or without enrollment".